**Do I need my own cache so Claude doesn't call the same tool again on the next question? I assumed each turn starts from zero.**

A turn doesn't start from zero if you keep sending the same `messages` history to the Claude API. Tool results from earlier turns are in that history, and Claude can reuse them.

Take an illustrative inventory agent that calls `claude-opus-5-6` with adaptive thinking and one lookup tool, `get_record`. For a first question about product MUG-7, it fetches MUG-7 and its supplier, SUP-2, whose record lists a 200-unit minimum order. The follow-up is "How about MUG-9? Can both share one order?" Claude fetches only MUG-9, sees that it also comes from SUP-2, and answers without a second supplier lookup, since the SUP-2 result is already in the conversation.